While documenting how long messages live, the developer of an anonymous pen-pal app on the Claude API wonders whether Anthropic ever keeps a message longer than normal, and whether she could tell.

In rare cases Anthropic preserves specific content beyond the standard retention window, for example when a safety review confirms severely harmful content that must be retained for an ongoing investigation. Under Access Transparency, available to eligible customers, that preservation is a logged, customer-visible action: an activity of type `cmek_preserve` is written to the Compliance API Activity Feed.

Preservation ordinarily follows human review. The event is still written when an automated safety pipeline initiated it, because the record reflects that the content's retention state changed, regardless of who changed it. She filters the feed with `activity_types[]=cmek_preserve` and does not assume that a human reviewer stands behind each result.